Three requirements sit on the whiteboard of a Berlin florist-wholesale platform: run the restocking agent at dawn, have the model run in the EU near the rest of the stack, and watch how much each run consumes. The C# developer finds no matching settings in Claude Managed Agents on Amazon Bedrock (beta).

Each missing feature has a substitute:

- **Scheduled deployments** are not available. Amazon EventBridge Scheduler starts the sessions on a schedule.
- **The inference geo setting** is not available. The prefix of the model's inference profile ID, such as `us.`, `eu.` or `global.`, determines where the model runs, so the agent's `Model` gets an ID that begins with `eu.`.
- **Session budgets** are not available. The application tracks each session's `usage` field, spelled `Usage` in C# and Go.